**NPRM Comment Tracker**

The NPRM Comment Tracker is an agent in the `regulatory-legal` plugin of Anthropic's Claude for Legal repository. NPRM stands for notice of proposed rulemaking. The agent does three things: it reviews open NPRM comment periods, it logs decisions, and it tracks deadlines. A user starts it with this command:

```
/regulatory-legal:comments
```

Its output is a draft for attorney review rather than legal advice.